**Some Claude API examples put a plain string in `content` and others use a list of objects. Which one is right?**

Both are valid. An input message's `content` may be a single string, or it may be an array of content blocks, where each block carries a `type`. The string form is shorthand for an array that holds exactly one block of type `"text"`. These two messages are therefore equivalent:

```json
{"role": "user", "content": "Hello, Claude"}
```

```json
{"role": "user", "content": [{"type": "text", "text": "Hello, Claude"}]}
```

Either form is accepted in the `messages` parameter, including when you count tokens with `POST /v1/messages/count_tokens`. The string is the shorter way to write one piece of text, and the array spells out each block and its type.